**Scheduled tasks in the Claude Desktop migration to Claude Enterprise**

Scheduled tasks migrate automatically when Claude Desktop moves from a cloud provider to Claude Enterprise, and each keeps its earlier state: a task that was on stays on, and one that was off stays off. The exception is scheduled Code tasks in folders that Claude Code doesn't trust, which are not migrated. After the migration, some scheduled tasks in the Claude tab can move on to run in the cloud.